Every morning, Priya, a release coordinator at a logistics company, finds builds that went red overnight and waited for someone to decide whether a test was flaky, why the build broke, or what the changelog should say. Her scripts handle deterministic steps well but stall wherever judgment is needed.

The AI-native SDLC playbook from Claude Academy addresses this with its CI/CD integration and deployment play. Claude Code runs non-interactively inside the pipeline and takes on those judgment steps: triaging a flaky test, writing the changelog, working out why a build broke.

Priya should not start there, though. The play has two prerequisites: AI in the PR review loop, and hooks as approval gates. The gates have to be in place before automation starts speeding changes through them, so she confirms both first and then adds Claude Code to the pipeline.